Five rounds of prompt tuning on a Claude-powered tractor-parts finder have been paid for, and the dealership's developer still can't say whether any version beats the original. Scores on his 30 test queries, each run once, drift up and down. He would ship a prompt that was five points better.

He skipped a comparison that belongs before hill-climbing, the practice of improving an app round by round against an eval (a scored set of test inputs). First compute the noise floor of the pass-rate, about `1/sqrt(n·reps)` for `n` cases and `reps` repetitions each. Then set that number beside the improvement worth acting on.

His floor is roughly ±18 points against a five-point target, so the eval could never have seen the win. Cases and repetitions should be budgeted together up front. Reaching about ±5 points takes `n·reps` near 400.